Ines, an operations analyst, had dozens of past conversations and a weekly report task copied over when her company moved its setup. She wanted to pick up where she left off and to know how the scheduled job would run.

The relevant setting was `claudeAiImport` with `automatic3pImport`. From Claude Desktop v5.11492.0 (2026-11-12), most Cowork and Chat sessions copied by that version or later continued with no prompt to confirm.

Scheduled tasks followed their own rule. A task on Auto or on Skip all approvals arrived on Auto, subject to the managed key `autoModeEnabled`. For a Cowork task, `autoModeEnabled` had to be set to `true`. For a Code task, the key only had to be something other than `false`, so leaving it unset was enough. Her report was a Cowork task, so her administrator needed an explicit `true`.